**`ls` checks for skill files in the Claude Agent SDK**

`ls .claude/skills/*/SKILL.md` lists project skills, and `ls ~/.claude/skills/*/SKILL.md` lists personal skills. Run them to verify the filesystem location when the Claude Agent SDK doesn't find a skill. Project skills are available only in the current project, while personal skills are available across all your projects.

```bash
# Check project skills
ls .claude/skills/*/SKILL.md

# Check personal skills
ls ~/.claude/skills/*/SKILL.md
```